At most three hues appear on an oncall chart, one for each kind of problem, with everything normal left in grey; different shades of a single hue are never used to tell problem kinds apart. Names for the series sit at the ends of their lines, and a legend is drawn on the chart only when that chart's spec asks for it. These colour and labelling rules apply to every chart covered by `references/charts.md` in the claude-tag-oncall plugin.